Trigger eval queries, the prompts that test whether a skill's description gets the skill invoked, need to be substantive enough that Claude would actually benefit from consulting a skill. That requirement comes from the skill-creator skill in Anthropic's claude-plugins-official GitHub repository. It calls simple queries like "read file X" poor test cases, because they won't trigger skills regardless of description quality. The skill makes this claim about Claude without tying it to a specific model version.